**I'm new to this. The webpages Claude Opus 5.6 makes for me work, but they look plain. Do I need a long design brief in the system prompt?**

A very short prompt already makes a large difference, and it belongs in the `user` message that requests the work. Claude Opus 5.6 keeps visual work such as artifacts, webpages, and 3D scenes simple unless you ask for more. Add this to your request:

```text
Make visuals look better.
```

In Anthropic's testing, those four words improved most visuals, with illustrations and graphics gaining the most. There is a cost to plan for: output tokens went up by about 15–40 percent, and requests took considerably longer to finish.